**Authorization server checks for a failed plugin sign-in**

An authorization server that lacks a registration endpoint, or that doesn't accept the redirect URI `claude://claude.ai/mcp-auth-callback/sdk`, fails requirements for signing in to a plugin's remote MCP server outside **Code** in Claude Desktop on 3P (third-party). Administrators should verify both the endpoint and the redirect URI when a user reports the message "Claude couldn't sign you in to `<server-name>` through this plugin."